**The `uploads/` folder of a Chat conversation**

`uploads/` is the folder in a Chat conversation's working directory where Claude Desktop on third-party (3P) places attached files. Each entry is either a copy or a hard link, which is a second name for the same file on disk. The app uses hard links wherever the filesystem allows them. As a result, edits to the original file made while the conversation is open can be visible to the conversation.